**Does Claude come up with its own buckets when it routes support tickets, or do I have to supply them?**

You supply them. Ticket routing is a classification task: Claude analyzes the content of a support ticket and places it in a category from a set that you defined beforehand.

What the categories represent is up to you. They can be based on issue type, on urgency, on the expertise required to resolve the ticket, or on other factors relevant to your support team. Anthropic's example prompt, for instance, classifies by the customer's intent and offers `Support, Feedback, Complaint`, `Order Tracking`, and `Refund/Exchange`. A team that cares more about who can solve a problem could define categories around required expertise and list those in the prompt instead.